"Deprecated" is the status of extended thinking on Claude Platform. The setting fixes a thinking budget with `budget_tokens` and exists for earlier Claude models, in cases where adaptive thinking isn't available. Five model IDs support it:

- `claude-opus-4-6`
- `claude-sonnet-4-6`
- `claude-opus-4-5-20251101`
- `claude-haiku-4-5-20251001`
- `claude-mythos-preview`

A model with no extended thinking answers thinking type `"enabled"` with a 400 `invalid_request_error` that points to adaptive thinking and effort.